**Getting an agent's hooks and MCP servers in a main-thread session**

An agent definition in Claude Code can declare its own hooks and MCP servers in its frontmatter. For an agent running on the main thread, support for the two arrived two days apart. Hooks came first: the `hooks:` field started firing in version 2.1.116 on April 20, 2026. Servers followed, when version 2.1.117 started loading `mcpServers` on April 22, 2026. Both changes concerned sessions launched with the `--agent` flag.